Someone who wants to get better at collaborating with AI, and who cares about doing so ethically and safely as well as effectively and efficiently, can study a structured method for it on Claude Academy. The method has four parts, namely Delegation, Description, Discernment, and Diligence, and is therefore called the 4D framework. The open online course that teaches it is titled "AI Fluency: Framework and foundations."